# Digests in the MCP Skills Extension: what they prove and what they do not

SEP-2640, the Skills Extension proposal for the Model Context Protocol (created 2026-04-23, status Final), lets a server expose Agent Skills as MCP resources. A skill is a directory containing at least a `SKILL.md`. The server describes each skill with an entry, and the entry's `resources` array has one `{uri, digest, size}` item per file. The SEP records the design as accepted, and the current MCP specification is authoritative for later changes.

A digest is the SHA-256 hash of a file's raw bytes. It is written as `sha256:{hex}`, where `{hex}` is 64 lowercase hexadecimal characters, and it describes the file found at that item's `uri`.

The host, meaning the application that loads skills for a model, MUST check every listed file it retrieves against the digest for that file. A mismatch has several possible causes. The content may be corrupted, it may have been tampered with, or the skill may have been updated after the listing was fetched. The host does not need to know which cause applies, since unverified content MUST NOT be used in any of these cases.

`SKILL.md` gets a second check. After fetching it, a host holding an entry from `skills/list` or `skills/get` MUST parse the YAML frontmatter and compare each field with the entry's `frontmatter` object. A discrepancy counts as a verification failure equivalent to a digest mismatch, and the skill MUST NOT be loaded.

A matching digest is limited evidence. Digests carry no signature, and the server that supplies the file also supplies its hash. A match therefore shows that listing and content agree with each other, and shows nothing about whether either deserves trust. A gateway or other intermediary can rewrite both together, so hosts MUST NOT treat a match as a security boundary.